To find out which event types an MCP server has, one MCP Inspector CLI command covers all pages of them. An event type with invalid `x-mcp-header` annotations is left out of the main listing and shows up under `excluded`, so that is the place to look when an expected type is missing. The server must advertise the Events extension and the connection must be modern (protocol 2026-07-28 or later). The method that does this is `events/list`:

```bash
mcp-inspector --cli https://example.com/mcp --protocol-era modern --method events/list
```